Rushing between meetings, a portfolio manager starts a request for a results write-up and forgets to say which company or period she means. The earnings command in the equity-research plugin of Anthropic's anthropics/financial-services repository covers this case in its first step, Gather Information. It tells Claude to parse the input for two things: a company name or ticker, and a quarter, written in a form such as Q3 2024 or Q2 FY25. When they are not provided, the command has Claude ask:

```
"What company's earnings would you like to analyze?"
"Which quarter? (e.g., Q3 2024)"
```

She can answer those two questions, or include both items at the start next time. The examples show that a fiscal-year label like Q2 FY25 is accepted alongside Q3 2024.